`injectHosts` is an array of host strings on a `mask` entry in Claude Code's `sandbox.credentials.envVars` setting. It lists the hosts where the sandbox proxy can substitute the variable's real value, and each host must also be allowed by `sandbox.network.allowedDomains`. When the field is absent, the proxy can substitute most variables' real values on requests to any allowed host. Ports are ignored in matching. An IPv6 destination is written as the bare compressed address with no brackets, such as `"::1"`.

```json
{ "name": "GITHUB_TOKEN", "mode": "mask", "injectHosts": ["api.github.com"] }
```